A contract-review tool starts every customer's session with the same long instructions, followed by a conversation that differs for each person. The developer wants a fixed reuse point after the instructions and a moving one for the chat.

Prompt caching in Claude's Messages API allows both in one request. An explicit breakpoint, `cache_control` on a content block, caches the system prompt, which is written as a list of text blocks. A top-level `cache_control` turns on automatic caching, which follows the last cacheable block of the conversation.

```json
{
  "model": "claude-opus-5-6",
  "max_tokens": 1024,
  "cache_control": { "type": "ephemeral" },
  "system": [
    {
      "type": "text",
      "text": "You review commercial contracts.",
      "cache_control": { "type": "ephemeral" }
    }
  ],
  "messages": [{ "role": "user", "content": "What are the key terms?" }]
}
```

This uses two of the 4 breakpoint slots. Amazon Bedrock (`bedrock-runtime`) rejects the top-level field with a 400 error.